Priya runs a bakery and holds a little digital currency alongside her other investments. She has seen that an assistant can be tied to her trading account, and she wonders whether it deals only with shares or reaches coins as well. The tool list of the Webull plugin for Claude answers her. It includes three crypto tools, named `get_crypto_bars`, `get_crypto_instruments` and `get_crypto_snapshot`. They belong to a plugin that the Claude marketplace presents under the tagline "Your Global Multi-Asset Trading & Analysis Powerhouse", and which connects a Webull account to Claude for exploring global financial markets through natural conversation. Priya can add it with the "Add to Claude" link on the Webull listing, connect her account and ask her crypto questions in the chat.